**I've used Jackson for years, so I marked a field `@JsonProperty(required = false)` to make it optional in my Claude structured outputs schema. It still comes out required. Bug?**

That's the expected behavior. When the Claude Java SDK derives a JSON schema from a class for structured outputs, it always marks every property as required, and it disregards the `false` in that annotation.

```java
static class Person {
    public String name;

    @JsonProperty(required = false)
    public String deathYear;
}
```

Both `name` and `deathYear` are required in the resulting schema. For a value that doesn't always apply, one approach is to describe a fallback value:

```java
@JsonPropertyDescription("The year the person died, or 'present' if the person is living.")
public String deathYear;
```